A chief executive of a regional furniture distributor is tempted to hold off on the most advanced AI for a few years and watch what competitors do. Todd Lohr of KPMG, asked by Anthropic in November 2026 what he would tell leaders weighing frontier models, advised against waiting. He could not think of a business or industry that would escape some level of disruption from AI, and said "wait and see" is not likely a sustainable answer for most organizations. His advice was to "adopt and secure at the same time." In practice, Lohr said, leaders should think through safety and security, define the guardrails, and put them in place so they can move faster through the enterprise. Deployment should be aligned to business strategy and goals and done in a safe and secure manner.